**What to prepare before pitching an MCP Interest Group**

*I want to propose a discussion group for the MCP community and would like my answers ready. What does the form ask for?*

The Interest Group creation template in SEP-1302, a Model Context Protocol proposal created on 2025-08-05 and preserved as a Final historical record, has five items:

1. The facilitator or facilitators, an informal role that shepherds or speaks for the group.
2. The maintainer or maintainers, meaning official representatives from the MCP steering group. This item is optional.
3. Any potential overlap with other Interest Groups.
4. How your group differentiates itself from the related ones.
5. The first topic you want to discuss.

Under that proposal, the template is filled out in the #wg-ig-group-creation Discord channel.